`fonts.googleapis.com` and `fonts.gstatic.com` are the hosts that an artifact in Claude Desktop or claude.ai contacts when it loads a typeface from Google Fonts. Neither host is required on an enterprise allowlist. With both blocked, artifacts still render, using fallback typefaces in place of the Google font. An administrator who blocks them should reject the requests quickly instead of dropping them silently, so the first render isn't delayed.